Someone on a food delivery company's dispatch team asks which model Claude actually uses in their Slack channel. The engineer investigating has only Slack's IDs, and the channel may be taking the value from a higher level.

The Anthropic Terraform provider's Claude Tag data sources for one channel or workspace, `anthropic_beta_claude_tag_slack_channel` and `anthropic_beta_claude_tag_slack_workspace`, have an argument for each problem. The underlying API is in beta for Claude Enterprise organizations only.

`find_one_by` starts from Slack's own IDs and finds the Claude Tag ID: `slch_` for a channel, `slws_` for a workspace. The second argument switches the read from stored settings to those that apply after inheritance, which answers the dispatcher's question:

```hcl
include_inherited = true
```